Security teams that need Claude Code session records for audits and eDiscovery can pull them, from both the CLI and the desktop app, through the Compliance API on Claude Enterprise. The same Enterprise API brings activity and audit logs into a SIEM, a security information and event management system. Usage numbers travel a separate way: metrics on sessions, tokens and cost are exported from Claude Code to an observability stack using OpenTelemetry.